**Q: It's called `subject_prefix`, so my federation rule matches any token subject that starts with my string, right?**

Not without a trailing `*`. In a Claude API Workload Identity Federation rule, a `subject_prefix` lacking that final asterisk has to equal the entire subject of the identity token. The field suits issuers that always write the subject in one consistent format, and the value should name your organization or project together with the branch or environment. GitHub Actions writes the subject in more than one format, so for its tokens match on `claims` instead, for example `repository_id`, `repository_owner_id`, `ref` and `event_name`.